Scheduled exports from a plant's MES, historian, inspection system and planning tool usually end up in a shared drive, feeding somebody's spreadsheet. Anthropic's Claude for Manufacturing plugin takes the view that files like these, more than connectors, carry most real manufacturing data. To use them, one skill reads the export folder together with live connectors, matches records on the plant's existing identifiers, and hands back a single dataset that explains each unmatched record. That skill is `data-consolidate`.